**A browser action breaks midway and a new tab is left open**

Your browser automation starts an action that Claude requested through the browser use tool on the Claude API, a tab pops open, and then the action fails. The reply describes the failure in text and repeats `toolset_name` with the value `browser`. It leaves tab information out, because failures never carry the tab-reporting `browser_state` block. The new tab gets no `tab_opened` entry and shows up in the `tabs` inventory of the next successful result. What identifies the reply as a failure is the `tool_result` field `is_error`, set to `true`.